**Q: Just installed Claude's browser extension and I'm staring at an empty box. Any help figuring out what to ask it?**

Claude in Chrome has a feature for this called contextual suggestions. It offers prompt suggestions and helpful tips based on the website you are visiting, so you have a starting point without inventing a request from scratch.

Go to a site where you'd like help, and click the Claude icon in the Chrome toolbar to open the side panel, which stays visible as you browse. The extension runs on paid plans: Pro, Max, Ultra, Team, and Enterprise.